**Users stare at a blank screen while Sonnet 5.5 reasons about a long write-up. How much would `between_tools` help?**

It can help a lot, at some risk to accuracy. The Claude Cookbook's memo test (November 2, 2026) ran Sonnet 5.5 at `high` effort five times per setting. With adaptive thinking, the first text appeared after 15.8s; with `thinking: {"type": "between_tools"}`, which skips up-front thinking, it appeared in 0.5s. The memo also finished 10.7 seconds sooner, at 23.2s versus 33.9s. However, only 3 of 5 decisions were right, against 5 of 5 with adaptive thinking. The setting can limit time to first token (TTFT) and time to last token (TTLT) on reasoning-heavy tasks a user waits on, provided you check accuracy on your evals. It works only at `high` effort or below.